A maintenance supervisor has compared replacement compressors using weighted scores. His manager tells him to show how solid the result is, and he is unsure what such a check should actually report.

The trade-study-report skill in the Claude for Manufacturing plugin lays it out. In a trade study, options are ranked by weighted criteria, and the sensitivity analysis varies the weights across the range a reasonable reviewer would consider. The skill has Claude answer four questions:

1. Does the winner change?
2. At what weighting does it flip?
3. Which criterion is the decision actually sensitive to?
4. Is there an option that never wins under any plausible weighting?

The check is needed because weights are judgment calls. The answers show whether the leading compressor is a finding or an artifact of the weights as typed, and whether any candidate can be dropped.